**What staff keep and lose after the move**

For a town-hall meeting, Colin needs one slide telling retail head-office staff what changes when they leave Claude Enterprise. A regional manager has already asked whether she can still talk to Claude from her phone between store visits.

Claude Desktop on 3P, the desktop app on a third-party cloud provider, keeps most day-to-day work the same. It includes Chat, Cowork, projects, artifacts, memory, scheduled tasks, file upload, skills, plugins, connectors, and Code.

The slide also needs the gaps. Voice mode, Claude Security, and Claude Tag aren't available, and Claude in Chrome works only with the Enterprise Admin Console. After the cutoff date, the last day to access work in claude.ai, users no longer have the Claude mobile apps or claude.ai. The manager will use Claude Desktop on her work computer.